**Q: I have the `sqlite3` command and don't want to write any code. How do I add the IMAP UID column to the email-agent demo's database by hand?**

Feed the migration file to the SQLite CLI. For the email-agent demo in the anthropics/claude-agent-sdk-demos repository, the manual command is:

```bash
sqlite3 database/emails.db < database/migrations/add-imap-uid.sql
```

Here `database/emails.db` is the SQLite database holding the emails, and the `<` redirect sends the SQL in `add-imap-uid.sql` to it. That migration adds an `imap_uid` column to the `emails` table for storing IMAP server UIDs. Nothing gets deleted, since the demo's migrations are additive. Expect `NULL` in the new column for emails already in the database; only emails synced after the migration have UIDs populated.